A crossword-construction helper is tested against several Claude models with preserved thinking, including `claude-sonnet-5-6` and `claude-opus-5-5`. The developer wants one consistent outcome: if his code alters earlier conversation content and invalidates a thinking block, the request should fail loudly, whichever model answers.

The Claude API offers this through a beta control. On every request, he sends the header `anthropic-beta: thinking-binding-controls-2026-08-01` and sets:

```json
{
  "thinking": {
    "type": "adaptive",
    "block_binding": {
      "prefix_mismatch_behavior": "error"
    }
  }
}
```

With both in place, a block that fails the prefix check (the comparison of what precedes a thinking block with what preceded it when Claude produced it) returns a 400 error on every model. If the header is absent, the model might let failing blocks through without an error. A clean test run made without the header therefore proves nothing about his code.